# Checking macOS permissions in Anthropic's local computer-use demo

Screen Recording and Accessibility are the two macOS permissions checked by the computer-use-best-practices reference implementation in the claude-quickstarts repository. This instructional demo runs Claude computer use locally on a Mac without Docker, and its README advises running it inside a disposable macOS VM. The module that performs the check of both permissions is `computer_use/preflight.py`.